**Is there a separate async endpoint with its own data terms, or is this all regular Messages traffic?**

The applicable endpoint is the regular one, `/v1/messages`. The data handling terms for async tools apply when that endpoint is used with the wait tool or with tool results whose `status` is `"running"`. A running result tells Claude that a slow call is still open, and the wait tool is what Claude calls when it has nothing else to do until an outcome arrives.

For those requests, zero data retention (ZDR) status is eligible, with restrictions for Covered Models. A message thread isn't ZDR eligible, so on a thread its retention governs the entire conversation instead. HIPAA status is not eligible.